# How to recover when a `/` command in Claude Code doesn't run

These steps apply to an interactive terminal session of Claude Code. Start from the reply you received.

**If the reply is `Unknown command`:**

1. Check the spelling. When Claude Code offers a name, as in `Did you mean /help?`, run that name.
2. Type `/` plus a few letters of the name to list what this session has.
3. For a command that a plugin or MCP server provides, confirm that the plugin is installed or the server is connected in this session.
4. For a documented command such as `/schedule`, `/web-setup` or `/auto-mode-setup`, find its row in the commands reference and check the requirement given there. Your plan, platform, or authentication method may not meet it.

**If the reply cites organization policy:** Some commands have their own message for this case, for example `Cloud sessions are disabled by your organization's policy`. The name was recognized, and the policy is what disables it.

**If `/code-review ultra` replies `Diff is too large for ultrareview`:** The command exists, but the diff against the base branch exceeds the size limits for ultrareview, the review that runs in a cloud session. There are two ways to shrink it:

1. Name a base branch nearer to your work, so only the diff against that branch is reviewed:

   ```text
   /code-review ultra develop
   ```

2. Break the change into smaller branches and review them one at a time. The message lists the files with the most changed lines, so move those to a separate branch first.